# Questions and Answers on Autonomy and Control in Claude Tag

Claude Tag brings Claude into shared team channels. Its access model, agent identity, gives Claude its own accounts rather than borrowing a user's.

**Why not let Claude use the permissions of whoever asks?**
That approach suits a personal assistant, but Anthropic says it fails here for two reasons. Agents have become more autonomous, and Claude Tag is used by multiplayer teams. When more than one person steers Claude, no one person's permissions would be correct every time.

**What does growing autonomy look like?**
Agents schedule their own tasks for later, and they respond to events long after the requester has logged off. Users set up routines that trigger the agent in certain situations, but it works largely on its own. In its post on agent identity, Anthropic wrote that the length of task an AI agent can reliably complete alone "has been doubling roughly every four months."

**If no single user's permissions apply, who can call on Claude?**
By default, any member of the channel can tag it, since the identity belongs to the channel. Admins have the option of scoping a channel's profile to the least-privileged member.

**Can that default be tightened?**
Yes. Enterprise plans offer role-based access control (RBAC), with which admins choose which members can invoke Claude at all. Claude Tag can also be disabled in particular channels.

**How can an admin see what Claude did after the requester logged off?**
Claude Tag records each routine, memory write and network call made with agent credentials. Those actions also appear in each connected system's own logs, because Claude works under its own service accounts.